**If I add a site to `allowed_hosts` in a Claude Managed Agents environment, only the web tools can reach it, right?**

No, the access is wider than that. In an environment with `limited` networking, a host in `allowed_hosts` is open to the sandbox as well as to `web_search` and `web_fetch`. Listing is still required: under `limited` networking the two web tools reach only the hosts in `allowed_hosts`, so every site a job reads with them has to appear there. An environment with no hosts listed leaves both tools returning no page or search result. When you add a competitor's pricing site so that `web_fetch` can read it, count that site as reachable by the sandbox too.